# Design note: how AI Fluency for Scientists is sequenced

AI Fluency for Scientists, a beta Claude Academy course, has six sections, and each one ends with something the learner has gained.

| Section | What the learner has at the end |
|---|---|
| Lay the groundwork | An understanding of ways to collaborate with AI, and rules for what data to share |
| Give AI the context and goals it needs | An AI that knows their research, methods and goals, plus five experiments to try |
| Build good habits for working with AI | Seven habits that work with any AI tool |
| Learn to work agentically | A tested skill and an agent that reports weekly |
| Find the edge of Claude's evolving capabilities | A first-hand sense of how far AI can go today, and a more ambitious version of one of their ideas |
| Set benchmarks for the progress that matters to you | A personal benchmark |

The course's three builds each respond to a problem that it names.

**Generic answers.** Without context about a scientist's work, AIs tend to reply generically. The remedy is context that persists between sessions, which yields a workspace where Claude already knows the research.

**Time saved only while present.** A chat requires the user to direct every step, so the benefit stops when the user leaves. Working agentically means handing over an entire workflow and knowing whether to trust what comes back. The matching build is an agent that finds new papers in the learner's field and reports each week.

**Uninformative public scores.** New models appear frequently, and published scores say little about one person's tasks. The five-task benchmark is a repeatable check that shows in minutes whether a new model is better at the learner's own work.